**`{ type: "disabled" }` and the effort ceiling on Claude Opus 5**

`{ type: "disabled" }` is the `thinking` value that turns thinking off, and Claude Opus 5 accepts it only when `output_config.effort` is `high` or lower, meaning `low`, `medium` or `high`. Combined with `xhigh` or `max`, it makes the Claude API return a 400. The request fields, in TypeScript SDK form:

```typescript
// Claude Opus 5: accepted
thinking: { type: "disabled" },
output_config: { effort: "high" },

// Claude Opus 5: 400
thinking: { type: "disabled" },
output_config: { effort: "max" },
```